Tee-time booking at a chain of golf courses is spread over four codebases: a Python pricing job, a TypeScript web server, a C# kiosk backend and a Go notifier. Each team planned to write its own HTTP wrapper to reach Claude through AWS.

No wrapper is needed. Claude in Amazon Bedrock serves the Messages API on the `bedrock-mantle` endpoint, and the Anthropic client SDK supports it through a Bedrock-specific package or module. That package or module supplies a dedicated "Mantle" client, and its name depends on the language:

| Language | Client |
| --- | --- |
| Python | `AnthropicBedrockMantle` |
| TypeScript | `AnthropicBedrockMantle` |
| C# | `AnthropicBedrockMantleClient` |
| Go | `bedrock.NewMantleClient` |

The pricing job and the web server share a class name. The kiosk backend's C# class adds `Client` at the end, and the Go notifier gets its client by calling the function `bedrock.NewMantleClient`.